**vault credential webhooks in Claude Managed Agents, full list please, plus which one should wake somebody up**

There are four. `vault_credential.created` fires for a new credential. `vault_credential.archived` fires when a credential is archived directly or through archival of its vault. `vault_credential.deleted` fires on direct deletion or on deletion of the vault, and it leaves nothing to fetch, so the event itself is final. `vault_credential.refresh_failed` fires when an MCP OAuth credential fails to refresh, and it is the only one of the four that reports a failure, which makes it the natural one to alert on.

```python
data = event.data  # event from client.beta.webhooks.unwrap()
if data.type == "vault_credential.refresh_failed":
    alert_oncall(data.vault_credential_id)
```

`alert_oncall` is your own paging function in this Python example.